Apache-2.0 is the license on the `moremas/build-with-claude` repository, the upstream project behind a set of Cardputer skills for Claude. The same license covers the Claude Code plugin that vendors (includes a copy of) that skill content. The plugin is cwc-makers, which Anthropic publishes in the `claude-plugins-official` marketplace for the Code-with-Claude Makers Cardputer kit.